**A hook written in Python gets held**

Leila's plugin tidies commit messages with a hook that runs a Python file from the plugin. The Claude plugin directory holds it for a reviewer under **Scripts the validator couldn’t follow**.

The directory's validator follows only plain shell scripts. It holds a file when a hook, an MCP or LSP server command, or a `` !`…` `` line in a skill or command does any of these:

- runs a non-shell file from the plugin
- passes a whole directory to an interpreter
- runs a shell script that itself runs another file

A script that `SKILL.md` only tells Claude to run isn't part of this check.

To avoid the hold, Leila rewrites the hook's logic as a shell script that names each path as `${CLAUDE_PLUGIN_ROOT}/<file>`, using the variable Claude Code sets to the plugin's installation directory. A shell wrapper around the Python file would still be held.